**Q: My Jotform survey has collected answers. What can the Survey Builder plugin for Claude show me about them, and can I get down to single replies?**

That work is handled by `survey-results`, one of the pieces included in Jotform's Survey Builder plugin for Claude. It explores survey responses, ratings, recommendation scores, themes and individual replies. Single replies are therefore covered, alongside broader views such as ratings and themes. The Claude marketplace listing describes the plugin as exploring "permitted replies," and it works with forms that the user can access after connecting a Jotform account.